**Watchlists in a Claude equity research plugin**

Create, list and update are the three actions named in a set of watchlist tools offered through the Claude marketplace. Each action has its own tool: `watchlist-create` for the first, `watchlist-list` for the second and `watchlist-update` for the third. They come with Pinegap, the AI-powered equity research platform that can be added to Claude as a plugin, and they account for three of its 18 listed tools.